**Analyze phase in Claude's financial workflows**

Analyze is the second phase of a financial analysis workflow with Claude, coming after Retrieve (pulling data from integrated sources) and before Create (building deliverables). In this phase Claude processes and interprets the retrieved data to identify trends, calculate metrics and generate insights. Its methods are calculations, comparisons and pattern recognition, which transform raw data into actionable intelligence for the final memo, presentation, model or dashboard.